**Client retry or server retry after a refusal?**

When Claude Sonnet 5.6 refuses a request, the second attempt on another model can come from your client, through the SDK middleware or retry code you write. It can also happen on the server, where the default fallback model gets the request and must be able to accept it. Mid-conversation tool changes, for one, are not accepted by Claude Sonnet 5. The server route needs both `fallbacks: "default"` and the beta header `server-side-fallback-2026-07-01`. It is called server-side fallback, a beta feature on the platforms that support it.